Priya maintains an automated refactoring bot for a game studio, built on the Claude TypeScript Agent SDK. The agent moves into a separate git checkout to make its changes, and her test runner needs to know which directory that is. Her workaround scans the disk for recently created folders and sometimes picks the wrong one.

A separate checkout of this kind is a git worktree, and the `EnterWorktree` tool returns information about it directly:

```typescript
type EnterWorktreeOutput = {
  worktreePath: string;
  worktreeBranch?: string;
  message: string;
};
```

Her runner can read `worktreePath`, a required string, and run the tests in that directory. `message` is also always present and can go into the bot's log. `worktreeBranch` is optional, so a status line that prints the branch has to handle results where the field is absent.